**Thinking as output: billing, limits and effort on the Claude API**

Thinking is the reasoning Claude produces before or alongside its answer, and the Claude API counts it as output. Two consequences follow.

The first is billing. Claude 5 and later models think by default, so a request written for a model where thinking is off by default begins paying for thinking once its model name changes. The field `usage.output_tokens_details.thinking_tokens` reports the tokens spent on thinking. Recording it before and after lowering effort shows what the adjustment saved.

The second is the output limit. `max_tokens` is a single ceiling shared by thinking and answer text. A value chosen by estimating only the length of the answer often falls short when Claude reasons through a hard request, and the response ends with `stop_reason` equal to `max_tokens`. The remedy depends on whether that reasoning was useful. If it was, increase `max_tokens`. If it wasn't, reduce effort. When thinking alone fills the limit, Resumable Messages lets Claude carry on with the same reasoning in a further request.

Effort, the setting that is raised when a request needs more reasoning and lowered when it needs less, therefore influences both cost and truncation. Changing it has a side effect. The top-level effort is part of the cached prompt, as is `thinking.type`, so altering either one partway through a conversation can stop cached content from matching. Pick both values at the start and leave them fixed. A conversation that needs different effort for some turns should use per-message effort, which keeps the cache.